**A conversation to have before subscribing**

Ingrid handles software procurement for an engineering firm that already has an organization with Anthropic and a discount. One project team now wants to use Claude through its Google Cloud project and has asked her to approve the subscription today. She assumes that the new usage will simply sit inside the firm's existing Anthropic organization.

That assumption is wrong for Claude Models on Google Cloud (Anthropic managed), the Claude API that Anthropic operates and bills through Google Cloud Marketplace. Subscribing to its Marketplace listing creates a separate Anthropic organization for the Google Cloud project, apart from any organization the company already has. Anthropic's advice is direct: "If you have a discount, talk to your account representative before you start." Since Ingrid's firm has a discount, her first step is to contact its account representative, and the subscription comes after that conversation.